A tenant usage key in Claude for Government is a key that can read analytics across the organizations in a tenant. Tenant admins at eligible customers can create one such key. The feature is in beta and was announced in the Claude changelog on Dec 17, 2026, alongside the Analytics page in the tenant admin portal.